`user_profile_ids` is a filter on the `anthropic_workspaces` data source of the Anthropic Terraform provider, added in version 0.2.0 (2026-12-15). With it, the data source returns only the workspaces that have one of the given user profiles attached, and it accepts at most 10 IDs. That version also added IAM user and root user caller types for Amazon Bedrock, as well as reporting of automatic approvals of spend-limit increases.